**When configuration yields no URL policy**

If a setting loads as empty and gets passed where a policy function belongs, Claude's browser toolset (beta, Python and TypeScript SDKs) blocks all navigation to URLs, which prevents an unnoticed loss of checking. Omitting the option has the opposite outcome, with no URL checked, and a TypeScript `undefined` counts as omitting it. The blocking values are `None` for Python's `url_policy` and `null` for TypeScript's `urlPolicy`. Below, `MyBrowser` extends `BetaAbstractBrowserToolset20260801` and `backend` drives the browser.

```typescript
const blocked = new MyBrowser(backend, { urlPolicy: null }); // refuses navigate to any URL
const unchecked = new MyBrowser(backend, { urlPolicy: undefined }); // option unset
```